The `/ip-clause-review` skill in Anthropic's claude-for-legal repository names implied license as one of four jurisdiction-dependent issues that Claude should flag in its jurisdiction note. According to the skill, common-law jurisdictions may read in an implied license where the written grant is silent, meaning a license that the text does not state. Civil-law jurisdictions, it says, tend not to do so.